Newly made Lead of a Model Context Protocol (MCP) Working Group, Olena has been sending maintainers occasional direct messages about progress and is unsure when anything formal is due.

SEP-2149, the MCP Group Governance and Charter Template (Final, created 2025-01-15), sets a quarterly schedule for Working Groups: updates come at the end of January, April, July and October. Each one covers progress against deliverables, blocked items and escalations, membership changes, upcoming priorities and resource needs. Olena writes the update as a document and posts it in her Working Group's GitHub Discussions category. Talking it through with the Core Maintainers in a core maintainer meeting is optional. If she takes over in May, her first update falls at the end of July. The SEP describes the process as accepted and does not track changes made afterward.